An owner lifts the restriction on manual Claude Tag edits to disconnect a Slack workspace, a change the beta Claude Tag API (Claude Enterprise only) cannot make, and then moves on to other work. From that moment the restriction refuses nothing, so hand edits to instructions or the model are no longer stopped by it. Protection returns only when an owner goes to claude.ai and turns Claude Tag read-only mode back on.